**Q: I hit my plan's usage limit halfway through a plugin eval suite. I assumed Claude Code would stop and flag the results as partial. Is that what happens?**

No. When runs of `claude plugin eval` end with a usage-limit or rate-limit error partway through, the suite still finishes and isn't marked `partial`. The absence of that marker therefore doesn't show that every run was graded.

The runs that ended on the limit score 0 without grading, and the command exits non-zero. Watch for the stderr warning "ended on an API error and scored 0 without grading", then re-run after the limit resets. Before Claude Code v2.1.299, runs that ended on an API error were graded on what they had produced.